**`has_more` and `next_page` as a pair**

`has_more` and `next_page` drive paging on Claude Compliance API directory endpoints such as List organizations and List organization users. While `has_more` is `true`, send the `next_page` token, unmodified, as the `page` query parameter. The last page looks like this:

```json
{
  "has_more": false,
  "next_page": null
}
```

The `before_id` and `after_id` cursors belong to the Activity Feed and play no part in directory paging.